A site supervisor is tired of reading the same generic safety sheet to his crew each morning while the safety manager spends hours on yesterday's footage. Anthropic's case study of Presien, whose /loop platform uses Claude to reason over construction and mining site data, reports changes to both jobs. Safety managers moved from hours of daily video review to starting each day with an AI-generated risk briefing, which lets them act on issues immediately. Supervisor briefings were generated from real incidents observed hours earlier, replacing generic templates. Compliance monitoring also changed, from periodic manual checks to continuous, policy-aware analysis. One site safety manager said: "I used to spend the first two hours of every day watching videos and filling in reports. Now I walk the site instead."